Deciding the next step of a multi-step task can fall either to Claude or to code. Claude makes that call on every turn when a Claude Agent SDK program runs one agent alone, and it still does so when a lead agent delegates to subagents. Handing the decision to code means using a dynamic workflow, where a JavaScript script that Claude wrote determines what runs next. The Python package `claude-agent-sdk` supports this at 0.2.90 and above.